A developer at a customer-support software company wants to delete a nightly job. The job loops over every client to whom the company offers Enterprise Frontier Safeguards (EFS) on Claude Platform and confirms that each one is still approved. Now that a webhook delivers status change events, the loop looks redundant to her.

The job should stay. Status change events let a platform check sooner than its schedule would, but they don't cover every change, so a platform that relied on them alone could miss one.

Tracking approval works like this: on a schedule, retrieve each customer's user profile and read its `programs.efs` field. Her job is written in Go, where the field is `Programs.Efs`, and C# uses that same spelling. The webhook remains useful as a prompt to run the same check early for one client.